**I'm fairly new to Git. Claude made a branch during a cloud session in the Claude Desktop app, and I can't find it on my laptop. What do I actually type to get it?**

Two commands do it. A cloud session in the desktop app's Code tab can create a branch that your laptop doesn't have, so you fetch the branch first and switch to it second. In a terminal inside your local copy of the repository, run:

```bash
git fetch origin <branch-name>
git checkout <branch-name>
```

Replace `<branch-name>` with the real name in both lines. To avoid a typo, click the branch name in the session and select **Copy branch name**, then paste it.